Two time costs remain when a Claude model runs its tool calls from a script rather than requesting them turn by turn. First, a code execution container has to start and the model has to write the script, a fixed overhead on the job. Second, your code continues to handle the tools, so every call travels from the script to your code and back again. A job with only a few small calls may not recover that overhead. These are the tradeoffs of programmatic tool calling on the Claude API.